Helen has a startup hook in Claude Code that supplies a changing set of files to monitor through `watchPaths`. She needs one handler to respond to all of them and is about to write `"*"` as its filter.

For the FileChanged event, leaving the matcher out is the better choice. The matcher still filters which hook groups run when a watched file changes, and an omitted one matches every watched file while adding nothing to the watch list:

```json
{
  "hooks": {
    "FileChanged": [
      {
        "hooks": [
          { "type": "command", "command": "/path/to/handle-change.sh" }
        ]
      }
    ]
  }
}
```

A `"*"` matcher would match every file as well. However, FileChanged matchers also build the watch list, and Claude Code would register that value like any other, as a literal file named `*`.